Claude Code can be started on a repository in two ways. In Claude Desktop, open the Code tab and pick the repo. In a terminal, change into the repo's directory and run the `claude` command:

```
cd <your-repo>
claude
```

After either route you can give Claude Code a task straight away, for example by pasting in the error message from a bug.